Claude on Google Cloud, the offering for running Anthropic's Claude models on Google Cloud, runs on serverless infrastructure. That infrastructure scales with the workload, and Anthropic says it provides exceptional performance. According to Anthropic, teams can get started on it immediately, a point the company makes under the heading "Simple to deploy, made to scale."